"Which tile do I even pick?" asks Tomasz, an office manager who doubles as the identity admin for a veterinary group. He wants staff to reach Claude through their usual OneLogin sign-in and is looking at the list of apps he could add.

Claude's single sign-on (SSO) setup with OneLogin uses a custom SAML connector as the application. With OneLogin Super User access, Tomasz does the following:

1. In the OneLogin Admin portal, go to **Applications → Applications → Add App**.
2. Search for "SAML Custom Connector".
3. Select "SAML Custom Connector (Advanced)".
4. Name it "Claude" and click "Save".

The saved app is where he then enters SAML settings, maps the email attribute and assigns people. These steps are the same for Claude Team plans, Enterprise plans and Console organizations with a parent organization.